`ID` on `anthropic.ContainerParams` and `OfString` on the `Container` union both send a previous container's id to the Messages API, and Agent Skills decide which one applies in the Anthropic Go SDK. A request with skills sets `ID` inside `OfContainers`, next to the same `Skills` used before. A request without skills puts the id in `OfString`. Both forms are non-beta.

```go
// with Agent Skills
Container: anthropic.MessageCreateParamsContainerUnion{
    OfContainers: &anthropic.ContainerParams{Skills: skills, ID: anthropic.String(id)},
},

// without Agent Skills
Container: anthropic.MessageCreateParamsContainerUnion{OfString: anthropic.String(id)},
```